# Identity settings in Claude Desktop deployment activities

An administrator can create or replace an organization's Claude Desktop deployment configuration, which tells members' desktop apps which inference provider to use and which desktop policies apply. The Compliance API feed at `GET /v1/compliance/activities` records each such update as a `claude_desktop_deployment_configuration_updated` activity.

One of its optional fields is `identity_settings_changed`, an array of strings. It concerns settings that are not URLs but that decide whose provider, project, account, tenant or client the desktop apps use. Each entry is the path of a setting that the update added, changed or removed. The values never appear, so the array shows that a tenant changed without showing the old or new tenant.

## Inference settings

- The provider itself (`inference.provider`) and its region
- The Vertex AI project
- The Azure AI Foundry resource and tenant
- The Bedrock sign-in account, role and region
- The credential kind
- The AWS region handed to a credential helper program
- The OAuth, OIDC and workforce client ids, audience and billing project

## Settings outside inference

Managed MCP servers contribute their own entries: which preset a server is, and its search provider, tenant, client, cloud and scope. A tenant change appears as `mcp.managedServers["<server name>"].tenantId`. The claude.ai import client id, at `claudeAiImport.oauthClientId`, also belongs to this array.

## The first version

When the configuration is at its first version, `identity_settings_changed` lists every identity setting that the configuration states. The companion array `local_execution_settings_changed` follows the same rule and lists every local-execution setting stated in that first version.